A former physiotherapist is about to build an appointment app for small clinics, and her list of features grows every evening. With AI coding tools each one looks cheap, so she can't see where to stop.

The MVP stage chapter of Anthropic's guide "The Founder's Playbook: Building an AI-Native Startup" describes this risk. It calls scope creep without friction one of the defining failure modes of AI-era MVPs (minimum viable products). Its advice is to use Claude to create a scope document before a single feature gets built. The document has three parts: what the MVP does, what it deliberately does not do, and feature amendment criteria. Those criteria name the specific evidence from real users that would justify adding something new. For her, a proposed feature waits until clinic staff supply the evidence that the document asks for.